Midway through writing a paper's introduction, an immunologist hits one narrow question about a mechanism. He does not need a survey of the whole field. He needs a direct answer with references that he can check.

Crow is the FutureHouse agent built for this kind of request. FutureHouse is a nonprofit that develops AI agents for scientists, and Crow is its general-purpose agent, specializing in literature search and precise answers. According to Anthropic's case study, it follows a systematic workflow from gathering information to delivering a final answer. Crow first collects scientific sources, then evaluates the evidence using Claude, and finally generates a scholarly, cited response to the specific scientific question. The citations are what would let the immunologist follow the answer back to the papers behind it.